**From 1 message to 73**

Seventy-three messages sat in an agent's conversation history on turn 37 of a run that had begun with a single user message on turn 1. The increase was steady, at exactly two messages per turn, and the count never dropped because no `compaction_control` setting was there to replace the history with a summary. The agent was `claude-sonnet-4-6` working through 5 support tickets on the beta tool runner of the Anthropic Python SDK. These counts come from the baseline run in the Claude Cookbook tutorial "Automatic context compaction" (November 24, 2025).